Imagine a Ruby application whose owners want it to start using Claude API version `2026-10-21`. The step that gets them there is an upgrade of Anthropic's Ruby client SDK to a new major version. The reason is that the API version sent by default is fixed per major version of a client SDK, with exactly one default for each. A Python or Java application adopts a new API version in the same way.